**We're reusing an existing Claude Tag bundle for our self-hosted runners. I believe everything that uses its credentials passes through our Agent Proxy request hook. Correct?**

Not if the bundle's **Everywhere** switch is on. In that state the bundle extends to sessions that people start at claude.ai/code, and it also extends to cloud sessions in Anthropic-hosted environments. Your request hook doesn't run in those Anthropic-hosted environments, so it won't see that traffic.

Look at the switch in both situations that affect coverage: when you add a credential to a bundle, and when you depend on a bundle that already exists, as you're doing here. The self-hosted Agent Proxy is in public beta.